**When rewriting history costs the model its reasoning**

Yuki's coding agent calls the Claude API, and to keep requests tidy it rewrites earlier turns, adjusts the system prompt and swaps tools mid-conversation. She suspects some of these edits discard reasoning from earlier in the conversation, but she doesn't know which ones or how much.

Claude Code v2.1.282 or later has a workflow for this in its bundled `/claude-api` skill:

```text
/claude-api preserved-thinking-migration
```

Typed at the Claude Code prompt, it finds the edits an integration makes to earlier turns, to its system prompt or to its tool list that invalidate preserved thinking blocks, the blocks that hold the reasoning at stake. It measures how much reasoning each edit drops. It then proposes fixes one at a time and re-measures after each change, so Yuki sees the effect of every fix separately.